A newly hired security manager at a university has budget to start measuring only a couple of things this term and needs to choose which. Anthropic's post "Preparing your security program for AI-accelerated offense" gives a direct answer in its recommendation on shortening incident response time: instrument dwell time and coverage before anything else. It offers two reasons. These are the two metrics that AI automation has the greatest ability to move, and both matter most when exploit windows shorten, which the post says is happening as exploits appear within hours of a patch. The manager would therefore put measurement of those two numbers ahead of any other metric, and add further instrumentation only once dwell time and coverage are being tracked.